Validation is phase 2 in the orchestration process of deployment-orchestrator, an example agent in the sample `enterprise-devops` plugin from the plugin-structure skill of Anthropic's plugin-dev plugin. It follows Planning and comes before Execution. The agent has four tasks in this phase: verify environment readiness, check resource availability, validate configurations and run pre-deployment tests.